**Two mystery slices in a cost chart**

An analyst at a marketing agency charts Claude Enterprise spending by model. His chart for October and November 2026 shows two odd slices, one with a blank label and one labeled "no-model". He is tempted to delete both as bad data.

Both slices hold real usage or cost. When a Claude Enterprise Analytics API cost or usage report is grouped by `model`, rows that aren't attributed to a model have `model: null`. Code execution and some flat fees are examples. These rows can have `context_window: null` as well. Before November 1, 2026 (UTC), some of them carry `model: "no-model"` instead, and the two values should be treated the same.

He can merge the slices with one Python step:

```python
if row["model"] in (None, "no-model"):
    label = "Not attributed to a model"
```

His parser should also accept a null `context_window`.